Five business units report to Ingrid's corporate finance team, and their board pages arrive in five different styles. She has just finished a set of variance slides in Claude Cowork that has the structure she wants, and she would like every unit to produce the same thing.

A Claude Cowork skill can capture it. A plugin skill, such as `/financial-statements` in the Finance plugin, is a starting point that she can customize, or she can save the finished task as a skill of her own:

```
Make what we've done in this task so far into a skill, or edit the /financial-statements skill with my feedback.
```

After a few minutes of conversation, the skill carries her three-slide structure, her materiality line and her CFO's preferred framing. Ingrid shares it with teammates so each unit's pages look like one deck.